A TypeScript developer wonders how one chat request about several stocks can become many parallel investigations whose findings are kept afterward, and whether he must write much Python to try it.

The Research Desk workshop in anthropics/cwc-workshops, built on Claude Managed Agents, shows that shape. The user chats with a head of research agent. That agent dispatches one filing analyst per ticker through a custom tool, which the app's own server fulfils. Each analyst delegates to sub-agent specialists, is graded by an outcome rubric, and writes what it learned into a shared memory store. The workshop calls this the fan-out/fan-in shape: many sessions feeding one durable body of knowledge.

On the language question, the app is Next.js + TypeScript. The only Python in the system is `edgartools`, the SEC filings package, and it runs inside the agents' sandbox.